Reaching a legal conclusion from the wording of a question alone is risky when the question looks harmless but hides a twist. The approach in anthropics/claude-for-legal is to recognize the fact pattern, pose a single catch question instead of a list of them, and wait for the answer. An answer pointing to a genuine issue leads to a flag for research and a handoff to the right place. This procedure is the trap check of the `is-this-a-problem` skill in the product-legal plugin.